**`wslInheritsWindowsSettings` as the only key in a Windows source**

`wslInheritsWindowsSettings` controls whether Claude Code on WSL reads managed settings from the Windows policy chain. When a Windows source holds this key and nothing else, Claude Code doesn't count it as a policy source, whether the value is `true` or `false`. A lower-priority source therefore still supplies the policy. This document is an example of one that isn't a policy source:

```json
{
  "wslInheritsWindowsSettings": true
}
```